`injection_location` and `networking.allowed_hosts` are separate controls on an `environment_variable` vault credential in Claude Managed Agents (beta). This credential type gives the agent a placeholder that is exchanged for the real secret at egress. The `allowed_hosts` array answers "for which hosts is the secret substituted?", while `injection_location` answers "into which parts of the request is it substituted?", meaning headers, body or both. The two are independent, so changing one leaves the scope of the other as it was.